The PHP SDK repository, along with the relevant documentation page, is the place to confirm any Claude Managed Agents class, method, namespace, field or behavior in the Anthropic PHP SDK that a developer has not seen in working PHP examples. These bindings should not be extrapolated from cURL request shapes or from another language's SDK. A class name like `BetaManagedAgentsAgentToolset20260401Params`, in the namespace `Anthropic\Beta\Agents`, shows how specific the PHP names are.